# Four Misconceptions About Saving Money with Claude Prompt Caching

Prompt caching on the Claude API stores a prompt prefix up to a `cache_control` breakpoint, and later requests with the identical prefix read it. Several plausible beliefs produce extra cache writes instead of reads.

**"A busy service should still send warm-up calls."** A pre-warm is a `max_tokens: 0` request that writes the cache ahead of traffic. When requests arrive no further apart than the cache's time to live (TTL), the first real one writes the entry and later ones hit it, so a separate warm call is purely an additional write. Traffic more frequent than every 5 minutes keeps the cache warm without any interval re-warm.

**"Warming every prefix we might need is cheap insurance."** Each distinct prefix costs a ~1.25× write. Speculatively warming many of them can cost more than the latency it saves, so skip it.

**"Agents working on the same context share a cache."** They share it only when the prefix is byte-identical. N parallel workers that each assemble a slightly different prompt write N separate entries, and none reads another's. Where input cost dominates, fewer lanes over one byte-identical prefix, or a single worker making N sequential passes, turn those writes into reads.

**"A marker on the newest block always finds the last turn's entry."** A breakpoint walks back 20 positions at most. Runs of consecutive `tool_use` or `tool_result` blocks count as one position each on the Claude API, but a long sequential tool loop or many text and image blocks can exceed the limit within one turn. The next request then misses silently. Add an intermediate breakpoint every ~15 positions, or mark a block within 20 positions of the previous turn's last cached block.